Custom instructions, channel memory, and routines are the customization features built into Claude Tag, Anthropic's hosted Slack app. Channel memory, for instance, holds instructions Claude keeps for one Slack channel and reads in every session there. A Slack bot built on the Claude API starts without these features, since it has only the tools and memory that its team codes into it.